**Q: What separates low and high scores for suppliers and for in-store tech in Anthropic's retail AI readiness matrix?**

Anthropic's Enterprise AI Transformation Guide for Retail scores these as two dimensions, each from 1 to 6.

For the vendor and partner ecosystem, limited integrations with manual data exchange score 1-2. Having key partners connected with some API access scores 3-4, and an open ecosystem with real-time supplier coordination scores 5-6.

Store technology readiness begins at legacy POS (point-of-sale) systems with limited connectivity (1-2). It rises to modern POS with basic store analytics (3-4), and tops out at connected stores with real-time inventory and associate tools (5-6).